`via_account_assignment` is an optional, nullable boolean in the `authorization_basis` of a `ccr_agent_proxy_credential_created` activity, the Compliance API event for a new Claude Code agent proxy credential. It is true when an owner or admin assigned the actor directly as a manager of the Slack channel (see `ccr_channel_manager_added`), rather than the actor holding a permission through a role. Events recorded before direct assignments existed lack the field, and absence is treated as false. When it is true, the related fields look like this:

```json
"authorization_basis": {
  "via_account_assignment": true,
  "via_full_manage": false,
  "via_entitlement_leg": false,
  "granting_role_ids": []
}
```